A developer building on the Claude API may want to know the size of a prompt in advance: to stay ahead of rate limits and spending, to decide which model a request should be routed to, or to adjust the prompt until it meets a target length. Each of these decisions depends on a token number that is available before Claude receives the message. The Claude Platform feature that supplies this number is called token counting.